`BetaClaudeTagBundleDomain` is the object returned by Get Bundle Domain, a beta Claude Tag endpoint in the Claude API. It describes a Bundle Domain, which is a network rule of a Bundle. The example 200 response shows eight top-level fields: `id`, `action`, `bundle_id`, `created_at`, `match`, `read_only`, `type` and `updated_at`. In that example, `type` has the value `"bundle_domain"`.